Between sending messages off for summarization and receiving the block, a Claude API application may feel like tidying an old message or launching a second summary because the history has grown again. Both are ruled out. Existing messages stay unedited, and a new compaction request waits until the outstanding one is swapped in or has failed. The one permitted change is appending fresh turns to the full history. These are the waiting-period rules of background compaction, which is in beta.